**Get Artifact Activity (Claude API, organization analytics)**

Get Artifact Activity is an endpoint in the organization analytics part of the Claude API. It returns artifact-creation activity for a given day, and it breaks that activity out by MIME type, the standard label that identifies a content format. The endpoint is called with the HTTP `GET` method at this path:

```
GET /v1/organizations/analytics/artifacts
```

The Claude API reference lists it on the Artifacts page of the organization analytics documentation.